**1920×1080 in, 1456×819 demanded**

A 1920×1080 screenshot fits a high-resolution-tier Claude model as it is, but a standard-tier model would scale it to 1456×819. If the screenshot is embedded in a Messages request to a standard-tier model and its `transformations` field sets `"oversized_image": "error"`, no scaling takes place and this text comes back:

```text
messages.0.content.0: image dimensions 1920x1080 exceed the maximum image size of a model named on this request and would be downsized to 1456x819; scale the image to at most 1456x819 or set the image's oversized_image setting to "downsize"
```

The status code is 400 and the error type is `invalid_request_error`.